To be prompted after a certain amount of time with Claude in one day, a user chooses the amount in settings, and Claude gives a soft nudge when it is reached. Nothing gets locked at that point, and continuing remains possible. The control that does this is the break reminder, which Free, Pro, Max, and Ultra plans offer in beta.